**Q: We stream Claude Fable 5 replies in Python. Does server-side fallback to Opus 4.8 work with streaming, and how would I spot the handover?**

It works. Pass the same `betas` and `fallbacks` arguments to `client.beta.messages.stream`. A switch inside the stream arrives as a `content_block_start` event whose `content_block.type` is `"fallback"`:

```python
from anthropic import Anthropic

client = Anthropic()
messages = [{"role": "user", "content": "Hello, world"}]
with client.beta.messages.stream(
    model="claude-fable-5",
    max_tokens=1024,
    messages=messages,
    betas=["server-side-fallback-2026-06-01"],
    fallbacks=[{"model": "claude-opus-4-8"}],
) as stream:
    for event in stream:
        if (
            getattr(event, "type", None) == "content_block_start"
            and getattr(event.content_block, "type", None) == "fallback"
        ):
            print("[switching to the fallback model]")
    final = stream.get_final_message()
```

This beta runs on the Claude API and Claude Platform on AWS. Some fallbacks emit no event, so confirm with `usage.iterations` on `final`.